Prompt caching leaves the token count in Claude's context window unchanged. On Claude Platform its effect shows up on the bill: tokens that are repeated, such as tool definitions sent with each request, cost less on subsequent requests. A cached set of tool definitions therefore occupies just as much of the context window as an uncached one, and caching alone won't free room for an agent that is running short of context.